**I figured every token exchanged through Anthropic's workload identity federation can be used only once. Is that guaranteed?**

Not for every token. Single use is governed by `check_jti`, a setting on the federation issuer (the OIDC provider registered through the Claude API's `POST /v1/organizations/federation_issuers`). It controls whether the jwt-bearer exchange enforces JTI single-use, which is replay protection, for that issuer's tokens, and it defaults to true.

The check applies only to assertions that carry a `jti` claim. A token without `jti` is accepted with no single-use enforcement, even when `check_jti` is true. To get replay protection, leave the setting on and make sure your provider's tokens include `jti`. Sending `"check_jti": false` turns the enforcement off for that issuer.